Web Search is optional context when building a financial model with Claude. When it is enabled, Claude can incorporate current market context and historical scenario precedents into the analysis. In Claude Academy's financial modeling example, the prompt asks Claude to search the web for healthcare SaaS customer concentration benchmarks and for recent growth trends in that sector, the latter to stress-test a 35% growth assumption.